How do you know that a new route is ready for the Kubernetes dispatcher in self-hosted Claude Managed Agents? Read a session through the new proxy or address while the dispatcher, which manages sandboxes, remains stopped. The servers were left running so far, so this request has something to reach. In an upgrade from 0.16.0 or earlier, the remaining steps, which apply the settings and restart the dispatcher, wait until that read returns `200`.